**Claude can't reach the token exchange**

Members complete the browser login, and the connector on a Claude Enterprise MCP tunnel still doesn't connect. Usually Claude has no path to the authorization server's token endpoint, so the exchange should travel through the tunnel. Add a route for the authorization server, and expect members to reconnect once the change is done. An Owner helps enter the route's tunnel hostname in the Tunnel OAuth configuration, under any **Registration endpoint** and under **Token endpoint**.